An engineer who administers SPIRE may still be unable to finish federating workloads with the Claude API, because the setup also calls for rights within the Anthropic organization. Permission to create just one or two of the object types is not enough. In the Claude Console, that person must be allowed to create all three building blocks of Workload Identity Federation: service accounts, federation issuers and federation rules.